A public library's staff dashboard shows the documents uploaded for Claude. Reading-club handouts are temporary, while the lending policy stays in place, and the Java developer needs an "Expires" column that reads correctly for both kinds.

In the Claude Files API, each upload returns a `FileMetadata` object, and its `expiresAt()` method returns an `Optional`. The `Optional` is empty for a file with no expiry, so the dashboard can print "No expiry" for the lending policy and show the value for a handout uploaded with `expiresInSeconds`.

```java
FileMetadata temporary = client.files().upload(
    FileUploadParams.builder()
        .file(Paths.get("/path/to/doc.pdf"))
        .expiresInSeconds(86400L)
        .build());
System.out.println(temporary.id() + " " + temporary.expiresAt());
```

The call should use `client.files()` with no beta header, which needs Java SDK 2.56.0 or later. Requests that send the old `files-api-2025-04-14` header get the expiry value back only when it is set. Expiry isn't a guaranteed-deletion control.